**Q: I've searched Claude's connectors directory twice and can't find Shop Pay or Link. Where are they? And will Claude Duet just spend my money once they're on?**

They aren't in the connectors directory. Link (Stripe's digital wallet) and Shop Pay (Shopify's wallet) are set up inside Claude Duet itself, and for now Claude Duet, which is a research preview, is the only place where they're available.

As for spending, Claude Duet is designed to check with you ahead of every purchase. Each purchase is then paid with a one-time card, and that card is valid for that single purchase only, so a second order needs its own approval and its own card.